**200 lines and 4 MiB: two thresholds for Claude Code instructions**

Two hundred lines and 4 MiB mark different problems for instruction files in Claude Code. Going beyond 200 lines costs extra context and can weaken how well Claude sticks to what is written. Going beyond 4 MiB is more severe, because a file that large gets skipped. Both figures concern CLAUDE.md files, the markdown files in which you give Claude persistent instructions for a project, a personal workflow, or an organization.